**A conversation about TLS interception and an MCP tunnel**

A platform engineer and a security engineer are preparing a Claude Enterprise MCP tunnel. Their forward proxy intercepts TLS, and their company uses Tenant Restrictions, Claude's network-level access control.

**Platform engineer:** We have two options. The proxy can exempt the tunnel client, or it can inspect all connections.

**Security engineer:** What would inspecting everything require of the proxy?

**Platform engineer:** For `elm.relay.anthropic.com` and `maple.relay.anthropic.com`, it must permit the WebSocket upgrade over HTTP/1.1 and leave `Authorization` and `X-Relay-*` headers untouched. It must also accept binary messages of up to 128 KiB and relay every binary message, ping, and pong without adding delay.

**Security engineer:** Suppose we exempt instead. I don't want other machines bypassing inspection.

**Platform engineer:** They won't, if we exempt those same two hostnames only for the tunnel stack's egress addresses. Inspection and Tenant Restrictions then keep covering everything else.

**Security engineer:** Would `api.anthropic.com` join the exemption?

**Platform engineer:** No. Because we use Tenant Restrictions, that hostname stays under interception with either option, and the organization that owns the tunnel has to be in our Tenant Restrictions list.

**Security engineer:** Is anything else common to both?

**Platform engineer:** Two settings. The setup component's requests to `api.anthropic.com` carry an `anthropic-beta` header that the proxy must pass unchanged, and the `Authorization` header must stay out of the proxy's logs.